When will I engage with AI, and when will I leave it aside? How will I use it to learn? What transparency do I commit to, and how will I keep my own skills sharp? A student who answers these questions has covered the contents of a personal AI collaboration policy, which the AI Fluency for Students course on Claude Academy encourages learners to create in its fifth lesson.